**Q: sed/grep or yq for parsing Claude Code plugin settings?**

It depends on the data. The parsing guide in plugin-dev's plugin-settings skill (anthropics/claude-plugins-official), which covers `.claude/plugin-name.local.md` files, recommends: "Use sed/grep for simple fields, yq for complex structures."

In favor of `yq`, a command-line tool for reading YAML, the guide lists proper YAML parsing, handling of complex structures and better list/object support. Against it, the guide notes that `yq` requires installation (`brew install yq`), is an additional dependency and may not be available on all systems.

Both approaches start from the same extracted frontmatter, the YAML between the `---` markers:

```bash
FRONTMATTER=$(sed -n '/^---$/,/^---$/{ /^---$/d; p; }' "$FILE")

# Simple field with grep and sed
ENABLED=$(echo "$FRONTMATTER" | grep '^enabled:' | sed 's/enabled: *//')

# List with yq
LIST=$(echo "$FRONTMATTER" | yq -o json '.list_field')
```